A team that wants the Claude API's full nine-model lineup for the compaction with preserved thinking beta (valid thinking blocks in turns kept after an API-written summary) has two other platforms to choose from. That lineup covers Claude Haiku 5.5, Claude Sonnet 5.5 and 5.6, Claude Opus 5.5 and 5.6, Claude Mythos 5.1 and 5.2, and Claude Fable 5.1 and 5.2. The two platforms are Microsoft Foundry (hosted on Anthropic) and Claude Models on Google Cloud (Google managed).